**Workspace fields on a federation rule**

`applies_to_all_workspaces`, `workspace_id` and `workspace_ids` are the workspace fields of a federation rule object in the example response of List Federation Rules, a beta Claude API endpoint (`GET /v1/organizations/federation_rules`). The first is a boolean, the second is a string and the third is an array of strings. The example shows them with these sample values:

```json
"applies_to_all_workspaces": true,
"workspace_id": "workspace_id",
"workspace_ids": [
  "string"
]
```